**Before I commit to `search_result` blocks for production on Bedrock: is this a beta, where else does it run, and what's its ZDR status?**

Search results, the Claude feature that lets `search_result` blocks produce citations to your own content, is stable rather than beta. It has stable status on each of these platforms:

- Claude API
- Amazon Bedrock
- Amazon Bedrock (bedrock-runtime)
- Claude Platform on AWS
- Claude Models on Google Cloud (Anthropic managed)
- Claude Models on Google Cloud (Google managed)
- Microsoft Foundry

Your Bedrock deployment is covered, including bedrock-runtime. On ZDR, the feature is eligible, with one qualification: restrictions apply to Covered Models, so check whether the model you plan to use falls in that group.